**Q: Which tools does the Polly plugin for Claude expose? Exact names, please.**

Polly, the team engagement plugin for polls, surveys, standups and Q&A, lists twelve tools on its Claude marketplace page:

- `cancel_draft`
- `close_polly`
- `create_polly`
- `draft_polly`
- `get_draft`
- `get_polly`
- `get_polly_results`
- `list_pollys`
- `reopen_polly`
- `search_templates`
- `send_reminder`
- `update_polly`

Three of the names contain "draft": `draft_polly`, `get_draft` and `cancel_draft`. Note the spelling of the plural in `list_pollys`, which ends in "ys". The only names that mention neither a draft nor Polly are `search_templates` and `send_reminder`.